Time to first visible output is a latency measure for Claude API applications. It is the length of time before the first output that a person or the application can use arrives. Two kinds of output qualify: the first text of the response, or the start of a tool call. Thinking that precedes them does not stop this clock.